The m5-onboard skill, the M5Stack provisioning skill in the cwc-makers plugin, accounts for Microsoft Store Python, which newer Windows 11 machines may have pre-installed. According to the skill, this Python works but has quirky PATH behavior, and it lives under `%LOCALAPPDATA%\Packages\PythonSoftwareFoundation.Python.*\`. The skill's `detect.py` script checks that location as well. Where there is a choice, the skill considers the version installed with `winget install Python.Python.3.13` more predictable.